**Marking a Google Cloud key with an EFS customer's profile**

On Google Cloud, the user profile ID attached to a customer's key must be all lowercase, unlike on Azure Key Vault, where capitals stay. This applies when a customer of a platform running Enterprise Frontier Safeguards (EFS) on Claude Platform creates their own Google Cloud KMS key. The platform needs the full resource name of the key in return. Two labels are involved: the organization label from the regular setup, and an extra one holding the lowercase ID, named `anthropic-efs-user-profile`.